**Say I ask Claude to start something slow in Epiq Discover. How does it find out when the work is finished, and where does the output turn up?**

With the Epiq Discover tools in the Claude marketplace, a long-running operation returns a job handle. That handle is polled with the `get_jobs` tool to follow the job on the eDiscovery platform. For short jobs, `waitUntilDone` works well. Once a job has finished, it carries a `downloadHandle` for its output. The sequence is therefore: start the operation, keep the job handle it returns, poll with `get_jobs`, and take the `downloadHandle` from the finished job to reach the result.